`^mcp__` is a regex matcher for hooks in the Claude Agent SDK. The SDK tests a matcher against the tool name, and this pattern triggers the hook for any MCP tool whose name starts with `mcp__`. Paired with the `PreToolUse` event, which fires before a tool call, it lets one callback audit MCP tool calls. In this Python registration, `mcp_audit_hook` is a function you define:

```python
options = ClaudeAgentOptions(
    hooks={
        "PreToolUse": [
            HookMatcher(matcher="^mcp__", hooks=[mcp_audit_hook]),
        ]
    }
)
```